**Q: I've written a test-runner script for my project. Where does it go, and how do I get Claude Code to run it in the background whenever it writes or edits files?**

Save it as `.claude/hooks/run-tests-async.sh` in your project and make it executable with `chmod +x`. Then register it as a `PostToolUse` hook in `.claude/settings.json` in the project root:

```json
{
  "hooks": {
    "PostToolUse": [
      {
        "matcher": "Write|Edit",
        "hooks": [
          {
            "type": "command",
            "command": "${CLAUDE_PROJECT_DIR}/.claude/hooks/run-tests-async.sh",
            "args": [],
            "async": true
          }
        ]
      }
    ]
  }
}
```

The `Write|Edit` matcher covers both tools, and `"async": true` lets Claude keep working while the tests run. Since it is asynchronous, the hook can report results to Claude but can't block its actions.